**Can traces serve as our full usage ledger?**

*We export OpenTelemetry spans for our Claude API traffic, so I planned to treat them as the definitive record of everything we used. Any reason not to?*

There are two, and either one leaves gaps. Span delivery is best effort, so a span might not reach you. A caller can also leave out a request's spans by turning off the sampled flag in the request's `traceparent` header.

Spans remain useful for debugging failed or slow requests and for tracking token spend and latency, but don't rely on them as a complete record of API usage. The Usage and Cost Analytics API also counts requests that have no spans, typically within 4 hours.